An attestation's `review_date` in claude.ai Security posture marks the end of its life: once that date arrives, the attestation is no longer in effect. An attestation is a person's recorded statement about a security control, with the value `completed`, `accepted_risk` or `control_failed`. It can end before its `review_date` if someone clears or changes it. On automatic and information-only controls, a change in the current value ends it as well.